A harness that splits building from grading can have both agents settle the meaning of "done" for each feature. In one pattern listed by anthropics/cwc-long-running-agents, the agent that builds and the agent that evaluates reach that per-feature agreement and record it in a file that the hook enforces. The README lists this among its next-layer patterns under the name "Sprint contracts."